**Which ID do I use to download something listed on a chat message?**

*First time with the Compliance API. The messages response lists files and artifacts for a Claude Enterprise chat. How do I get the actual content? Always `id`?*

It depends on which array the entry sits in, because you call the content endpoint that corresponds to that array. For an entry in `files` (mainly user attachments) or `generated_files` (files the assistant created through tool use), pass its `id`. For an entry in `artifacts` (versioned documents), pass `version_id` instead. Take this artifact:

```json
{
  "id": "claude_artifact_01HqRsTuVwXyZa2BcDeFgH4J",
  "version_id": "claude_artifact_version_01KmNpQrSt3UvWxYz5AbCdEfG",
  "title": "Dashboard Requirements Draft",
  "artifact_type": "text/markdown"
}
```

The value to send is `claude_artifact_version_01KmNpQrSt3UvWxYz5AbCdEfG`.